**File frame counts overstate file counts in Inference hooks**

File frames, the signed requests that Anthropic sends to a Claude Enterprise organization's AI security server when a member uploads a file covered by a file check (beta), have no one-to-one relationship with files. One file may show up in several frames, and every frame brings its own `request_id` and receives its own verdict. A document attached in a chat or a project, for instance, can generate two frames, and no field connects them. Uploading that document a second time adds yet another frame.